Multiplayer AI, as Claude Academy's course "Building effective human-agent teams" defines it, is a way of working in which a team's humans and its AI agents operate side by side in one shared space. Because they share that space, they also share context. This stands in contrast to single-player AI, where each person uses AI alone and information can end up siloed. Moving into a shared space changes that dynamic for the whole team.